**I pasted an entry with just a `url` field into Claude Code and it fails. Shouldn't it figure out that a URL means a remote server?**

It doesn't infer that. Claude Code treats any MCP (Model Context Protocol) server entry lacking `type` as a stdio server, which is a local process, so an entry holding a `url` without `type` fails. Add the `type` that matches the endpoint before you add the entry: `"type": "http"`, `"type": "sse"`, or `"type": "ws"`. For an HTTP endpoint:

```bash
claude mcp add-json example '{"type":"http","url":"https://mcp.example.com/mcp"}'
```

Check for this whenever you copy from an `mcpServers` block written for a different MCP client. A `wss://` address takes `ws`, and an endpoint described as SSE (Server-Sent Events) takes `sse`.